**From up to 20 candidates to three documents**

Narrowing as many as 20 retrieved candidates to a typical three is the job of re-ranking, the technique added at Level 3 of Anthropic's Claude Cookbook guide on retrieval augmented generation (RAG), published July 2, 2024. The recorded log shows the candidate count, the comma-separated choice and the parsed list:

```
17
0,3,8
[0, 3, 8]
```

Some replies carried spaces, as in `1, 5, 15`, and still became lists. With a pool of just one document, the selection was `[0]` alone. Claude 3 Haiku handled generation in that run, and Claude 3.5 Sonnet served as judge.